**Get Session Resource (Claude API, beta)**

Get Session Resource is a beta endpoint of the Claude API for Managed Agents. It retrieves a single resource that belongs to a session. The method is GET, and the path names the session first and the resource second:

```
GET /v1/sessions/{session_id}/resources/{resource_id}
```

One call returns one resource object, which describes a GitHub repository, a file or a memory store.